Suppose two misconfigured workers call the Compliance API in a loop. The first sends an ordinary Claude API key, and the second sends a valid Compliance Access Key that lacks the scope its endpoint requires. Only the second drains the shared per-minute budget, one unit for each 403. The first fails authentication, as an absent or unknown key would, and is rejected before the rate limiter counts it. If the second worker were calling the Security posture endpoint, its 403s would be free too, because scope checking there precedes rate limiting.